If a hook doesn't run in a chat on a device with Claude Desktop on 3P, compare the installed version with 1.52386.0, the earliest one that supports hooks in chats. When the missing hook belongs to a marketplace plugin and the session is a Code session, the number to compare against is 1.32352.0. Devices on older versions need an update before those hooks will run.